An onboarding tool for Claude Enterprise has two role choices, whether it creates an invite or updates an existing member through the Admin API. It can make the person a standard member, which is `user`. It can also make them a member whose permissions come from the custom roles on their groups, which is `managed`. Since the second choice ties access to groups, the key needs one scope beyond `write:members`, namely `write:rbac_groups`.